**Does `ant` send a stdin request body verbatim, or does it process the contents first? I'm thinking of running bodies that other people submit.**

It processes them. The `ant` CLI expands file references in a stdin document: for a value like `@./notes.txt`, it reads the named file and sends the file's contents in the request to the Claude API. This command, which creates an agent (a beta resource), sends the text of `notes.txt` as the system prompt:

```bash
ant beta:agents create \
  --name "Notes Agent" --model '{id: claude-opus-5-6}' <<'YAML'
system: "@./notes.txt"
YAML
```

A document can name any file that you are able to read. Whoever writes the body therefore chooses which of your files go into the request, so use a stdin document only if you trust its source as much as your own command line.